At a craft beer delivery startup, the pattern that pulls tagged values from Claude's reply finds nothing whenever a line break falls between the opening and closing tag. When it does match, stray spaces sometimes ride along into the routing table lookup.

The prompt asks Claude Haiku 5.5 (`claude-haiku-5-5`) for a one-sentence summary in `<summary>` tags and a category label in `<intent>` tags. Anthropic's Python ticket routing code extracts both from the reply text, `summary_and_intent`, like this:

```python
import re

summary_match = re.search(
    r"<summary>(.*?)</summary>", summary_and_intent, re.DOTALL
)
summary = summary_match.group(1).strip() if summary_match else ""

intent_match = re.search(r"<intent>(.*?)</intent>", summary_and_intent, re.DOTALL)
intent = intent_match.group(1).strip() if intent_match else ""
```

`re.DOTALL` lets the match span line breaks, and `.strip()` removes surrounding whitespace. If a tag is missing, the conditional produces an empty string instead of an error, so the router should expect an empty `intent` as a possible value.